One SDK can talk to both the hosted Claude Managed Agents service and a server that you operate. That compatibility comes from shared routes, a shared event stream, and a shared error format, and the product that provides it is self-hosted Claude Managed Agents. To get access, contact your Anthropic account team. A matching interface doesn't mean matching features: some are missing, some need a server setting, some behave differently, and features such as fast mode and web tools vary with your inference provider.